Claude Opus 4.6 is the model that LG CNS's Build Center relied on for core work in its Claude Code modernization projects, as described in Anthropic's case study. That core work covered four areas: architecture design, legacy analysis, complex code generation and multi-step workflow execution. The Build Center is the 200-engineer technology delivery organization of LG CNS.